**Which chats are at risk when a new-style project is deleted?**

*These projects hold remote sessions rather than chats, so I figured chats were irrelevant. Someone on my team disagrees. Compliance API, Claude Enterprise.*

Your teammate is right. Deleting a project in the new projects experience can affect two kinds of chats.

The first kind is chats of a classic project that was upgraded. They can continue in sessions in the cloud, and the upgrade moves most of the owner's sessions in the classic project to the new one. Delete project can delete some of those sessions.

The second kind is chats that the project's owner opened from a Cowork session that the delete removes. Such a chat can stop taking messages, and you shouldn't rely on it remaining after the call.